After a reorganization at a museum audio-guide company, a developer sits in two claude.ai groups. One group's custom role allows only reading the security review screen, and the other's allows making sign-offs. He asks which one wins.

The two settings belong to the **Security posture** row on a custom role's **Admin permissions** tab. **Can view** lets a member see the Security posture page and nothing more. **Can manage** lets a member see it, attest, and clear attestations, but not turn the page off and on.

When several sources of access fit, the first in this order applies:

1. **Owner**, **Primary owner**, or a custom role with **Owner access**
2. **Can manage**
3. **Can view**

He therefore gets **Can manage**, provided his role type on the Members page is **Custom**.